`handleKeyPress` and `messagesEndRef` supply keyboard sending and auto-scroll in the React `Chat` example of the Zoom plugin (anthropics/knowledge-work-plugins, Zoom Video SDK for Web). The key handler sends the message when Enter is pressed without Shift, calling `e.preventDefault()` first. The ref points to an element after the last message, and an effect that depends on `messages` scrolls it smoothly into view.

```typescript
const handleKeyPress = (e: React.KeyboardEvent) => {
  if (e.key === 'Enter' && !e.shiftKey) {
    e.preventDefault();
    sendMessage();
  }
};

useEffect(() => {
  messagesEndRef.current?.scrollIntoView({ behavior: 'smooth' });
}, [messages]);
```